The Baseline step of Anthropic's single agent loop kit changes its recommendation when the eval has uncovered chains, that is, sets of agents that run together in production but that no eval task covers. In that case the check-in recommends adding the missing tasks and running them on the unchanged system first. The recommendation includes the token estimate for running those tasks.